**Q: If I point the terminal MCP Inspector at a server I didn't write, could it sneak escape sequences into a tool description and mess with my terminal?**

The MCP Inspector TUI guards against that. Everything it displays from a server has its terminal control characters escaped and rendered as visible text, so a server can't rewrite your terminal.

The escaping covers all server-supplied content that the TUI shows: names, descriptions, results, resources, and error messages. If a tool description or a tool result contains control characters, you see them printed on screen as text instead of having your terminal act on them.